Keeping an organization's past Security posture responses from the Compliance API helps detect gaps, because the endpoint omits certain controls that the Security posture page counts and never says which. Those omissions can lower the passed number and the total alike, and a missing control must not be scored as Passed. A comparison with history catches only controls that appeared before; one absent from every response stays invisible. The value to compare is each entry's `id`, as in this Python line over two parsed responses:

```python
dropped = {c["id"] for c in earlier["controls"]} - {c["id"] for c in current["controls"]}
```